Some modernization projects were once ruled out as too complex, too risky or too demanding of resources. Anthropic's Code Modernization Playbook says development teams can now tackle them, and it points to software that places powerful coding models in the development workflow, with deep awareness of the codebase and a secure way to edit files and run commands in the environments teams already use. The playbook calls such software agentic coding tools and credits recent advances in them for the change.